Usage tier 1–4 rate limits were the condition under which two July 2025 increases on the Claude API reached an account immediately. Anthropic raised rate limits for Claude Sonnet 4 on July 17, 2025 and for Claude Opus 4 on July 24, 2025. In both announcements, customers with usage tier 1–4 rate limits were told that the changes applied to their accounts right away, with no action needed.